**One account for review, one spare server for testing**

If one colleague manages a connector's listing on claude.ai and a different colleague is the Claude Console Admin, the team hasn't yet met a condition for testing and review of sign-up with Claude, a beta feature. A Console Admin must manage the listing with the same Claude account. The team also needs a copy of its connector and authorization server that the listing doesn't point to, which is the test server.